The Claude Haiku 5.5 tokenizer, the component that splits text into the tokens the Claude API counts, is the one used by Claude 4.7 and later models. Compared with Claude Haiku 4.5, it turns identical input text into approximately 30 percent more tokens. That figure is an approximation, and the real increase depends on what the text contains. The tokenizer change leaves the format of the Messages API alone: requests, responses, and streaming events have the same shape on both Haiku versions.